**Q: Someone told me T-Mobile had Claude map one of its hardest systems in a weekend. True?**

A: True, according to Anthropic's December 17, 2026 article about T-Mobile's use of Claude. In one case, T-Mobile used Claude to map one of its most complex systems over a single weekend, and also to propose fixes for problems that customers had recently experienced. The article reported this as a single example of a wider practice: T-Mobile teams ask Claude to build a knowledge graph, a map of how a system works and what it connects to, before they change any code.